# Contributor Orientation: Working with the MCP Infrastructure Working Group

If you want to help with the tooling behind the Model Context Protocol (MCP) project, the Infrastructure Working Group (Infrastructure WG) is the group to follow. It operates under the MCP Working and Interest Groups governance rules.

**Finding people.** Go first to the Infrastructure Working Group discussion on MCP's Discord, where coordination starts. Working sessions, which review priorities, designs and ongoing work, take place as needed in the initial period. Meetings will be published at meet.modelcontextprotocol.io.

**Finding a task.** Look through GitHub issues in the relevant repositories, since that is where the group tracks its tasks, and take one on when your availability allows. A shared GitHub Project board for priorities, owners, status and target dates is planned in the charter.

**Areas you might work on.** One area is MCP's shared services, which the group improves together with their current owners:

- Planning is at https://plan.modelcontextprotocol.io.
- Voting is at https://voting.modelcontextprotocol.io.
- Meetings are at https://meet.modelcontextprotocol.io.

Another area is meetings and communication. It spans Google Workspace accounts, aliases, mailing lists, calendars, scheduling, agendas and notifications, along with Discord integrations and MCP bridges for important project events.

**How to build.** The charter sets three expectations for the group's work. It should build on existing repositories and tools. Its shared workflows should make resources easy to create, manage and remove. Configuration and changes should be recorded so that others can review and reproduce them.